Claude Haiku 5.5, Claude Sonnet 5.5, Claude Opus 5 and Claude Opus 5.5 are the four models that every cloud platform lists for classifier refusals in the Messages API. A classifier refusal is the response returned when a safety classifier declines a request. The platforms are Amazon Bedrock, Amazon Bedrock (bedrock-runtime), Claude Platform on AWS, Claude Models on Google Cloud (Anthropic managed and Google managed) and Microsoft Foundry (hosted on Anthropic and hosted on Azure). Each other model is absent from at least one of those lists.